Unsigned commits when `--configure-git` is absent, a skipped Git LFS `pre-push` hook, and an ignored system `core.hooksPath` when that path is writable all trace to one Claude Code release, 2.1.283 of September 25, 2026. These three behaviors belong to the git that lifecycle hooks use. The release also made the runner's own git always verify Anthropic's git route under Anthropic-managed git, a change to how `GIT_SSL_CAINFO` and `GIT_SSL_NO_VERIFY` are handled. The component involved in both changes is the self-hosted runner.